**I've inherited a codebase I barely know, and writing a CLAUDE.md from nothing feels like a lot. Can Claude Code draft one for me?**

It can, through the `/init` command, which generates a starter CLAUDE.md, the file that gives Claude persistent context about your project. Move into the project, start Claude Code, then type the command in the session:

```
cd your-project
claude
/init
```

Claude reads package files, existing documentation, configuration files and code structure, then produces a file tailored to the project. Anthropic's guide to CLAUDE.md says the result typically includes build commands, test instructions, key directories and the coding conventions Claude detected.